# A conversation about keeping the cache warm on Claude Sonnet 5.5

**Priya:** Our review tool waits for a person before every single turn, usually twenty minutes or longer. I want to send keep-alive requests, the tiny calls that refresh the 5-minute prompt cache. Anthropic measured them as cheaper than the 1-hour duration.

**Tomás:** They were cheaper when pauses were occasional. On Anthropic's triage job with Claude Sonnet 5.5, they saved 13% to 20% across runs with 5% of turns paused, and 3% to 10% with 10% paused. Those pauses lasted 6 to 32 minutes.

**Priya:** And when every turn waits?

**Tomás:** Once each turn had a pause of 6 minutes or more, the 1-hour setting won. Run against run, keep-alive cost about the same to 10% more at 6 minutes, about the same to 16% more at 20 minutes, and 64% to 80% more at 45. Bear in mind that's three sessions per cell, and two at 6 minutes.

**Priya:** Why two?

**Tomás:** The third was left out because 2 of its 39 keep-alive requests timed out. The cache expired ahead of those two turns, and writes reached 214,000 tokens where the other runs wrote 80,000 to 85,000. It ended 38% above that run's 1-hour session. Keep-alive works only while the refreshes arrive.

**Priya:** My other worry is a slow first reply when the reviewer returns.

**Tomás:** Anthropic looked at that on Claude Sonnet 5 and Claude Opus 5. With the 1-hour duration, the turn after a pause came back at warm-cache latency. That finding names those two models, so we should time Claude Sonnet 5.5 ourselves.

**Priya:** Then we use 1 hour from the first request.